Screenshots returned to the Claude API computer use tool stay in the conversation history, and each one adds roughly 1,000–1,800 input tokens. A long agent loop also moves toward two API limits, one on image count and one on request size, and the application has to shorten the history before reaching them. Tool result clearing is only a partial answer. It saves tokens and does not invalidate thinking, but the screenshots it clears still count toward both limits.